Prompt caching on Claude Sonnet 4.6 has three prices, each per million tokens (MTok). A 5-minute cache write costs $3.75 / MTok, a 1-hour cache write costs $6 / MTok, and a cache read costs $0.30 / MTok. The read price is 10% of this model's $3 / MTok base input price, a percentage that does not hold for every Claude model.